Not every rewrite of earlier conversation content deserves the same fix. On Claude models with preserved thinking, such as Claude Fable 5.2, a rewrite costs the reasoning that follows it or fails the request. One that nobody intended is simply deleted. One that the product wants moves to a form that only appends, and if that form is not available yet, its cost is measured before anyone decides. To sort them, an auditor writes down where the code makes the edit, which traffic class it affects, whether it was intended, and its cause as the Claude API names it, called the `pattern`.